**`Bash(npm run *)`, `Bash(git commit *)` and `Bash(git push *)` together**

These Claude Code settings combine two allow rules with one deny rule. The allow entries let npm scripts and git commits run without asking, and the deny entry refuses commands that begin with `git push`. The deny rule has a gap: a push written another way, such as `git -C . push`, isn't matched.

```json
{
  "permissions": {
    "allow": [
      "Bash(npm run *)",
      "Bash(git commit *)"
    ],
    "deny": [
      "Bash(git push *)"
    ]
  }
}
```